Finding out why a turn stopped in the Python Agent SDK means waiting for the final result message rather than checking individual assistant responses. An `AssistantMessage` does define a field for this, but its value is `None` most of the time. The turn's reason is reported on `ResultMessage`, in the field named `stop_reason`.

```python
# inside an async function
async for message in query(prompt="Create a Python web server"):
    if isinstance(message, ResultMessage):
        print("turn ended:", message.stop_reason)
```